The "cannot assess" band is a category in the hiring-screener skill of Anthropic's small-business plugin. It holds any candidate whose must-have or heavily weighted criteria came back as dashes, the mark for something the resume does not say. These candidates are not rejected, since a two-line email usually settles it, like the skill's sample:

```
Hi Marcus — quick question before we go further. Does your EPA 608
certification cover Universal? Wasn't clear from your application.
Thanks, Ray
```

The skill says this band is where a small business out-hires a company with an applicant tracking system.